**Descope plugin: developer tier**

The Descope plugin, a collection of Descope authentication skills in the Claude marketplace, carries the developer tier "Verified". The marketplace explains the label this way: "Verified plugins come from developers whose identity Anthropic has verified." The tier therefore says that Anthropic has verified the identity of the developer behind the Descope plugin.